# Briefing: Employee Adoption of DomusAI at Alter Domus

**The company.** Alter Domus has more than 7,000 people and is classed in Anthropic's customer case study as a large financial services company in EMEA. It administers private markets funds for asset managers and investors worldwide, handling the accounting, reporting and investor servicing behind each fund. Much of its staff's day goes to reviewing, creating and editing capital calls, distribution notices, capital account statements and the policies that govern them.

**The tool.** DomusAI is the internal AI assistant that Alter Domus built with Claude. Any employee can use it to search the company's trusted knowledge, to draft and review documents, and to get answers to policy, reconciliation and process questions. It works against employees' own documents and inside the guardrails of the company's AI platform.

**Adoption.** The case study reported that DomusAI reached 95% of employees, 51% of them daily.

**Design intent.** Wilson Tsai, the company's Head of Data & AI Engineering, said that Alter Domus didn't want ten teams building ten different ways to ask an AI a question. In his account, Claude gave the company one platform that it could govern properly while still getting out of people's way fast enough that they would actually use it.

**Reported effects.** According to the case study, answers are more consistent across teams and jurisdictions because everyone draws on the same knowledge. It credits a second capability, the Claude-powered document processing engine, with a separate gain: document volume no longer translates directly into manual review, so Alter Domus can take on new mandates.